**Q: Am I right that Zoom's `access_denied` just means the user said no, and that it's a different problem from `invalid_scope`?**

That's right. The authentication guide of the Zoom plugin for Claude lists them as separate OAuth errors with separate causes. `access_denied` means the user denied permission, and the guide's advice is to handle it gracefully. `invalid_scope` means the app requested an unauthorized scope, a scope being a permission such as `meeting:read` or `user:write`. The solution the guide gives for that error is to request only approved scopes. The first error therefore reflects the user's decision, while the second comes from what the app asked for.